**The pull request switch is missing, or threads don't follow**

Tomás, a data engineer, wants Claude to quit responding to reviews on his pipeline change. A friend at another company points him to a switch in Settings, but he can't find it.

Both use Cowork projects in Claude Desktop deployed with their organization's own model provider, with the project coordinator on and the GitHub connector set up. There, threads normally follow the pull requests that they opened, and the **Auto-fix pull requests** switch under **Settings**, **Claude Code** controls it. Tomás's organization has turned off the Code tab, so the switch doesn't exist for him. He can ask Claude in the thread to stop following instead.

A second exception works the other way. In an organization set up for HIPAA, threads follow their pull requests only once the user has turned on **Auto-fix pull requests**, or when the user asks.